Oskar builds a customer support agent that runs inside his company's backend. Its logs show a tool result telling the user to type a slash command, but nobody is sitting at a prompt to type it:

```text
MCP server "<name>" is disabled — re-enable it via /mcp to use its tools
```

His agent is an Agent SDK application, and the message means Claude called a tool on an MCP server (a supplier of tools for Claude) that is turned off, so the tool didn't run. The Agent SDK lets the application turn the server back on from code:

- **TypeScript:** call `toggleMcpServer()` with `enabled` set to `true`.
- **Python:** call `toggle_mcp_server()` with `enabled` set to `True`.

If Oskar's code turned the server off on purpose, he doesn't need to do anything about the message.